**If nothing is retained under Enterprise Frontier Safeguards, isn't an EFS workspace the ideal place for health data?**

No. Never send protected health information (PHI) to a workspace that uses Enterprise Frontier Safeguards (EFS). EFS is not a HIPAA-eligible service, and your Business Associate Agreement (BAA) doesn't cover it.

What EFS does give you is EFS ZDR, a zero data retention arrangement for the Claude API that is in beta. If your organization qualifies for EFS and sets it up, you can use Covered Models under it. Those models, Claude Opus 5.6 and Claude Fable and Claude Mythos 5, 5.1 and 5.2, otherwise require 30-day data retention unless your organization qualifies for zero data retention another way.